`default_config` is not limited to a single setting. In Claude Managed Agents (beta header `managed-agents-2026-04-01`), this object of toolset-wide defaults within the `agent_toolset_20260401` entry can hold `enabled` and `permission_policy` side by side:

```json
"default_config": { "enabled": true, "permission_policy": { "type": "auto" } }
```

The first field turns the toolset's tools on by default. The second selects the `auto` policy, under which a tool call can pause for approval. When nobody is watching the run, a paused call should be answered with `deny`, and `allow` should never be sent to every paused call.